A security engineer wants to watch an agent ask for network access and get one yes and one no before she trusts the idea. The openshell-policy demo in the GitHub repository anthropics/claude-quickstarts shows both. From `managed-agents/self-hosted-sandboxes/openshell-policy`, with the dispatcher, reviewer and audit services running, she runs:

```sh
make demo
```

The demo's ceiling, a signed file stating the most network access a session may hold, lets curl read `example.com` and nothing else. The first session's agent is blocked on `example.com`, proposes a read-only rule for curl, and the reviewer service approves it as inside the ceiling. Blocked next on `api.github.com`, the agent proposes another rule. The reviewer rejects it as outside the ceiling, giving the counterexample from OpenShell's prover as the reason, and the agent reports the refusal. The reviewer's terminal shows one line for each, ending `approved (within_ceiling)` and `rejected (outside_ceiling)`.